**Exporting rows as `shopping-list.csv` from an MCP App**

To give a user in Claude a file named `shopping-list.csv`, an MCP App describes it as an item of type `"resource"` with a `uri`, the MIME type `text/csv`, and the rows in `text`. The item goes into the `contents` of a request to `app.downloadFile`. Here `app` is an `App` from `@modelcontextprotocol/ext-apps` (1.1.2 or later), already connected with `await app.connect()`.

```ts
const { isError } = await app.downloadFile(
  {
    contents: [
      {
        type: "resource",
        resource: {
          uri: "file:///shopping-list.csv",
          mimeType: "text/csv",
          text: "item,quantity\nmilk,2\n"
        }
      }
    ]
  },
  { timeout: 600_000 }
);
```

Passing `600_000` milliseconds extends the SDK's default 60-second wait for a result. An `isError` of `false` means Claude started the download.